By Wednesday afternoon Anneliese, on a Claude subscription plan, has hit her session usage limit sooner than usual, and even modest requests in Claude Code feel slow. She had run `/effort ultracode` that morning and forgotten about it.

Ultracode lets Claude decide when a task warrants a dynamic workflow, a script that coordinates many subagents. One request can become a chain of workflows: one to understand the code, another to make the change, a third to verify it. Because this applies to every task in the session, each request costs more tokens and more time than it would without a workflow. On a subscription plan those tokens count against usage limits, so session and weekly limits arrive earlier.

For routine work she turns it off:

```text
/effort ultracode off
```